`--data-size [plugin]` is a flag of Claude Code's `claude plugin list` that measures each installed plugin's saved data directory, or only one plugin's when you name it as `name@marketplace`. It needs `--json`. The result is `dataDirSize`, an object with `bytes` and `human`, which is absent when the directory is missing or empty. A directory that exists but couldn't be measured gives `dataDirUnreadable: true`. Both fields cover marketplace installs only. A name with no install record prints `--data-size names a plugin that is not installed` and exits `1` instead of printing the list.

```bash
claude plugin list --json --data-size formatter@my-marketplace
```